**Q: Can I guess up front whether a job needs one of the stronger Claude models, before I try anything?**

You can get an early sense from two questions. How long would the work take you without AI? And how clear is the correct output? Longer projects and less clear outputs are where a more capable Claude model tends to help most. Those two aren't the whole picture, though. The stakes of the work matter, as does how easily you could verify the result yourself and how quickly you need a response. The best test is still to try the model and check whether Claude followed your instructions, finished the work and reached the quality you need.